**Q: I'm new to managing Claude Desktop on 3P. The built-in GitHub connector seems to come with a lot of tools. Can I choose which groups of them get switched on?**

Yes, through the `toolsets` string on the GitHub entry in the `managedMcpServers` key. The bundled connector is built on github-mcp-server, which organizes its tools into toolsets. List the toolsets you want enabled in one string, separated by commas:

```json
{
  "name": "github",
  "server": "github",
  "clientId": "YOUR_CLIENT_ID",
  "toolsets": "<toolset-a>,<toolset-b>"
}
```

Replace the placeholders with github-mcp-server toolset names. Leaving `toolsets` blank makes Claude Desktop on 3P use the bundled server's default toolsets. The separator is a comma here, while the entry's `scope` field uses spaces.